A systems administrator who works in shell scripts wants text turned into vectors without installing a Python library. Voyage AI's HTTP API lets her do it from a terminal.

The Claude Cookbooks embeddings guide gives the embedding endpoint as `https://api.voyageai.com/v1/embeddings` (POST) and states that the request header must contain the API key:

```bash
curl https://api.voyageai.com/v1/embeddings \
  -H "Content-Type: application/json" \
  -H "Authorization: Bearer $VOYAGE_API_KEY" \
  -d '{
    "input": ["Sample text 1", "Sample text 2"],
    "model": "voyage-2"
  }'
```

The request body is a JSON object. Its `input` field takes a single text string or a list of strings, and `model` names the embedding model, with `voyage-2` (default) and `voyage-code-2` recommended. Three further arguments are optional and default to `None`: `input_type`, `truncation` and `encoding_format`. In this command, the key comes from the `VOYAGE_API_KEY` environment variable.